**Swapping or detaching a workspace's key later**

*My plan was to attach a throwaway KMS key to our Claude Platform on AWS workspace to try CMEK, then switch to the real key next week. Any catch?*

That plan won't work, because attaching is permanent. Once a customer-managed encryption key (CMEK) is attached to a workspace on Claude Platform on AWS, you can't take it off the workspace, and you can't substitute a different key. The throwaway key would stay with that workspace. Before you click **Save** and **Confirm** on the Data retention page of the Claude Console, check that both the selected workspace and the selected AWS KMS key are the ones you mean to keep paired.